# Access Transparency: Recording When Anthropic Personnel Read Customer Content

Access Transparency is an Anthropic feature that gives an organization a record of the times people at Anthropic read its stored content. Anthropic announced it in the claude.com changelog under the title "Access Transparency is now available," stating that eligible organizations can request it. The changelog entry is tagged with two departments, Security and Legal, and with the API account type.

The feature covers two kinds of content: retained content from the Claude Messages API and retained content from Claude Code. Whenever Anthropic personnel read such content belonging to an organization that has the feature, an event is recorded.

That record is an event named `anthropic_access`, which Access Transparency adds to the organization's Compliance API Activity Feed. One event is added for each read, and it carries three pieces of information:

- when the access took place,
- which department made the access,
- why the content was read.

Two limits shape how the record should be read. The first concerns timing: Anthropic says that events arrive within 2 business days, so an entry can reach the feed some time after the read it describes. The second concerns scope. Access Transparency reports access by people and does not report automated processing, which means that automated handling of Messages API or Claude Code content produces no `anthropic_access` event.